The privilege-log-review skill in Anthropic's claude-for-legal litigation-legal plugin tells Claude to ask a question before working with a set of litigation documents: "Were any of these documents obtained through disclosure or discovery in legal proceedings?" If the answer is yes, Claude is to get confirmation that the use falls within those proceedings, that the user has permission or consent, or that the documents are now public. Without that confirmation, Claude is told to flag that the disclosed documents may have use restrictions.